Storage choices, API contracts, data flow and a component diagram are grouped together as one stage of work when Claude helps design a system with Anthropic's Engineering plugin. That stage is called High-Level Design. It is step 2 of the framework in the plugin's `system-design` skill, defined in `engineering/skills/system-design/SKILL.md` in the GitHub repository anthropics/knowledge-work-plugins, and it sits directly after Requirements Gathering.